R&D intensity and FCF conversion are two signals that S&P Global's Corporate Development tear sheet reference, in the anthropics/financial-services repository, reads from an acquisition target's financial summary. According to the reference, R&D intensity shows how much of the target's value is in intellectual property (IP) versus services. FCF conversion, calculated as free cash flow divided by EBITDA, is said to signal integration complexity, on the reasoning that high-capex businesses are harder to integrate.